**Q: My Claude Agent SDK script crashes with an exception when it hits the budget cap. Does that mean I lose the cost figure?**

No. A single-shot `query()` first yields the error result, such as `error_max_budget_usd`, and only afterwards raises in Python or throws in TypeScript. Your loop receives the result message with its `subtype` and `total_cost_usd` before the handler runs. Wrap the loop in try/except (try/catch in TypeScript):

```python
import asyncio
from claude_agent_sdk import query, ClaudeAgentOptions, ResultMessage

async def main():
    try:
        async for message in query(
            prompt="Audit every service in this repo for unhandled promise rejections",
            options=ClaudeAgentOptions(max_budget_usd=5.0),
        ):
            if isinstance(message, ResultMessage):
                print(f"{message.subtype}: ${message.total_cost_usd}")
    except Exception as error:
        print(f"Session ended with an error: {error}")

asyncio.run(main())
```

This describes Python SDK v0.2.127 and TypeScript SDK v0.3.219 and later.